Most commerce surfaces cap how many of an item one user can buy, for ticket allocations, promotional pricing, or fraud control, and an agent tests those caps by retrying, rephrasing, and parallelizing as no person clicking a button did. Checking the cart line as it would stand after the write stops a repeated "add two more" from slipping past, and processing a session's cart writes one at a time stops parallel tool calls from adding up over the limit. Anthropic's September 2, 2026 commerce agents guide generalizes this: limits apply to the resulting state rather than the request, and writes are serialized per session.